**Q: How long does Claude Code's cached org policy last offline?**

Plan for cached server-managed settings to expire 24 hours after the last successful fetch. These are the settings that Team and Enterprise Owners configure in the claude.ai console and that Claude Code fetches at startup and hourly during active sessions.

If the startup fetch fails while the cache is still valid, Claude Code warns in interactive sessions and in Claude Desktop's Code tab that the cached policy is in effect. Values held back at startup, such as cached `modelPricing`, `managedMcpServers` and withheld environment variables, remain held back until a fetch succeeds.